**Attributing Claude Tag cost to teams and to individuals**

To learn what each team spends on Claude Tag (Claude in Slack), give every team its own channel. Since spend is displayed by channel, each row then represents one team, and the limit on that channel serves as the team's budget. Cost per person isn't part of that view. Organizations on an Enterprise plan can get it from the cost endpoint of the Analytics API by grouping on `claude_tag_user_id`.